A logistics dashboard trims Claude's tool set as a conversation winds down. After one cleanup, the request that reports a finished route calculation fails with a 400 error. The developer finds that the cleanup left the wait tool unavailable.

Async tools in the Claude Messages API have a firm requirement. Whenever a request contains a running result (for a call still in progress) or a late result (delivered afterward), the wait tool must be available after the last message. If it isn't, the API returns a 400 error.

The dashboard's cleanup logic needs to leave the wait tool available in every request whose `messages` hold either kind of result. Declaring it on the first request is the recommended start, since adding it later changes `tools`, which invalidates the prompt cache.